To find out whether an organization's managed settings reached a particular machine, an administrator can read the setting sources that Claude Code lists there. A loaded managed source appears as `Enterprise managed settings`, and a list lacking that label means the source failed to load. The list comes from typing `/status` within Claude Code in a terminal. This is one of the first checks to make when plugin policy isn't behaving as expected.